Harvest season is the wrong time to change how an irrigation-planning assistant answers growers. Its maintainer still wants to know whether the app, which runs on Claude Fable 5.1, rewrites old turns in real conversations.

The Claude API offers a zero-risk way to look. Add one beta header to production requests and leave `thinking.block_binding` out:

```http
anthropic-beta: thinking-binding-controls-2026-08-01
```

The API then records its preserved-thinking check, which compares the replayed system prompt, tools and messages against what each `thinking` block was produced under. What the model receives does not change. On requests that get no error, failed blocks are listed as `thinking_mismatch_allowed` entries in `input_transformations`.

This locates the edits but says nothing about what enforcement costs. That measurement needs the `block_binding` field set, and it belongs on a test slice of conversations, away from the growers' live traffic.